**How to choose scopes for a Zoom Team Chat messaging app**

These steps follow the granular OAuth scope reference in the Zoom plugin for Claude, part of Anthropic's knowledge-work-plugins repository. Granular scopes are the permission strings listed for each Zoom API endpoint. Every scope named below exists in a plain form and in a form with `:admin` appended.

1. **Cover the basic message operations.** Sending a chat message uses `team_chat:write:user_message`. Fetching a message, including a forwarded one, uses `team_chat:read:user_message`. Editing and deleting use `team_chat:update:user_message` and `team_chat:delete:user_message`. Listing a user's messages has a separate scope, `team_chat:read:list_user_messages`.

2. **Add threads, reactions and read status if the app handles them.** Retrieving a thread calls for `team_chat:read:thread_message`. A reaction to a message is an update action, `team_chat:update:message_emoji`, and so is marking a message read or unread, `team_chat:update:message_status`.

3. **Separate the two write scopes for files.** The endpoint that sends a chat file lists `team_chat:write:message_files`, while the endpoint that uploads a chat file lists `team_chat:write:files`. File information is read with `team_chat:read:file`, and a file is deleted with `team_chat:delete:file`.

4. **Treat custom emoji as their own resource.** The reaction scope from step 2 is distinct from the scopes that manage custom emoji. Those are `team_chat:read:list_custom_emojis` for listing, `team_chat:write:custom_emoji` for adding and `team_chat:delete:custom_emoji` for deleting.